**Q: I'm new to all this. Where do the monthly API credits from my Claude Max plan actually end up? I've only ever used claude.ai and have no developer account.**

They go to a Claude Console organization that you link to your plan. Linking is how you claim the monthly API credits on Max, Ultra, and Team plans, and from then on the credits go to that organization each month. Not having one yet isn't an obstacle: you can create a Console organization during the claim flow, or beforehand at platform.claude.com. Pick with care, because you can link only one organization and changing it later requires contacting support.